**Q: I've always assumed an MCP host should just hand the model every tool from every connected server when a chat starts. That's what mine does. Is that wrong?**

It depends on how many tools you have. Passing the tool definitions of every connected server to the model at the start of each conversation is the naive Model Context Protocol (MCP) host implementation, and for a handful of tools it is perfectly reasonable.

The approach stops working as the host grows. With dozens of servers exposing hundreds of tools, the definitions alone can consume the majority of the context window, and this happens before the model has even read the user's message. At that point the host should move to progressive discovery, a pattern in which full definitions are loaded into context only as they are needed.